`EnvironmentWorker` covers the whole job of serving a `self_hosted` environment in Claude Managed Agents (beta): it polls for work, performs setup, and runs tool calls from start to finish. It also manages the `AgentToolContext` and the toolset automatically. The Python, TypeScript and Go SDKs include it as one of three helpers that offer different levels of control, and it is the one suited to most cases. The other two are the work poller and the session tool runner, each of which handles a narrower part of the work.